**Briefing for IT: Prophecy DataGPT**

*Subject.* Prophecy DataGPT is a Claude plugin from Prophecy that does data work for business teams. The points below are the vendor's claims that bear on data teams and IT.

*Vendor background.* Prophecy dates its work to 2017. It says that it has built governed, code-backed data workflows for the world's largest enterprises since then, and it describes DataGPT as carrying that engine into the AI tools already in use by teams.

*Where the work runs.* Everything executes on a platform that the company already owns, whether Snowflake, Databricks or BigQuery. Prophecy states that there is no separate engine.

*Review.* Data teams review and approve the workflows that the AI builds, and do not have to rebuild them. Open code in Git backs those workflows.

*Governance.* Prophecy names three ways in which business-built work stays governed. It is traceable to source, it is separated by team, and access is granted by invite or by domain.

*Knowledge graph.* DataGPT grows a knowledge graph out of the company's catalogs. By Prophecy's account, the graph learns from each workflow that is approved.

*Rollout.* A person can begin for free by signing up for a Prophecy account at the time of connecting. In a company that manages connectors, an admin can add the plugin for everyone.